**Why a bare script path is wrong for the Rust MCP client**

A Python file such as `./server/weather.py` may not be executable on its own, so naming only the script is an incorrect way to start an MCP (Model Context Protocol) server. Interpreted scripts need their runtime, such as `python` or `node`, named first. If the system cannot locate a command, an absolute path or a check of `PATH` is the remedy. In the Rust client of the MCP "Build an MCP client" tutorial, this rule applies to everything typed after `cargo run --`:

```bash
cargo run -- python ./server/weather.py   # correct
cargo run -- ./server/weather.py          # incorrect
```